Five jobs are declared for one example agent in Anthropic's claude-plugins-official repository: planning and executing multi-stage deployments, coordinating service dependencies, monitoring deployment health, executing automated rollbacks, and managing deployment approvals. They sit in the file's YAML header under the `capabilities` key, whose final entries read:

```yaml
  - Execute automated rollbacks
  - Manage deployment approvals
```

The agent that carries this list is deployment-orchestrator, from the sample Claude Code plugin `enterprise-devops`.